**`ask_when_auto_mode_cannot_check` (Claude Agent SDK for Python)**

`ask_when_auto_mode_cannot_check` is a `bool` on `ClaudeAgentOptions`, `False` by default. When it is `True` and auto mode's safety check isn't available, tool calls go to your `can_use_tool` permission callback rather than being denied. Claude Code still denies some calls itself, for example when the check times out, and it denies all of them if the session loads any custom auto mode block rule. Allowed calls run unchecked, so enable it only if a person answers. It requires Python Agent SDK 0.2.194 and Claude Code v2.1.339 or later.

```python
from claude_agent_sdk import ClaudeAgentOptions

options = ClaudeAgentOptions(
    can_use_tool=ask_a_person,  # your callback, answered by a human
    ask_when_auto_mode_cannot_check=True,
)
```